# Code review: converting MCP tools to custom tool declarations in Python

This review covers a function that declares an internal Model Context Protocol (MCP) server's tools as custom tools on a Claude Managed Agents agent. Custom tools are run by your own code, here a self-hosted sandbox worker. Managed Agents is in beta (`managed-agents-2026-04-01`) on the Claude API and Claude Platform on AWS.

```python
from typing import Any, cast
from anthropic.types.beta import BetaManagedAgentsCustomToolParams
from mcp import types


def to_custom_tool(tool: types.Tool) -> BetaManagedAgentsCustomToolParams:
    return {
        "type": "custom",
        "name": tool.name,
        "description": tool.description,
        "input_schema": cast(Any, tool.inputSchema),
    }
```

**Description: change needed.** A custom tool must have a non-empty `description`, and wrapped MCP tools get no exemption. Fall back to the name when the server supplies none:

```python
"description": tool.description or tool.name,
```

**Name: check before copying.** The API allows 1–128 characters drawn from letters, digits, underscores, and hyphens, and the name has to be unique within the agent. A server tool called `orders.lookup` breaks the character rule because of the dot. One called `read` or `bash` clashes with a built-in agent tool, and anything that starts with `mcp__` or `ant__` uses a reserved prefix. Each of these needs a new name, which must match the tool that the worker registers.

**Property names: a different rule.** Inside `input_schema`, property names may contain dots as well as letters, digits, underscores, and hyphens, but the length range is 1–64 characters. So `order.id` is a valid property name, while a 70-character one is not.

**Do not count on the helpers to repair this.** The Anthropic SDK's client-side MCP helpers retain the server's names and descriptions, and most schemas come through unmodified. Renaming, trimming, or inlining a nonconforming declaration falls to the developer.